About 1-2 minutes is the wait that the Claude Cookbook's financial Skills notebook expects for a focused 2-sheet Excel file, a size it presents as optimized for the Skills API. One sheet, "Portfolio Overview", holds holdings and performance. The other, "Sector Analysis & Risk", covers sector allocation and risk metrics. Together they make up the portfolio analysis workbook, which Claude produces through `xlsx`, Anthropic's Excel skill.